**Workbook values cited in a deck or memo**

When a figure in an Excel model is referenced from a deck or a memo, it should have a named range, meaning that its cell carries a name in the workbook. The condition is the outside reference: the rule covers any value that a deck or memo points to. Claude is given this instruction by xlsx-author, the skill that Anthropic's financial-services repository includes in its earnings-reviewer plugin for writing `.xlsx` files in headless runs.